**`language`, `path` and `startLine` on a Claude Code mod's `Code` element**

`language`, `path` and `startLine` are props of `Code`, the element with which a Claude Code mod draws source text. `language` names the language directly. As an alternative, `path` gives Claude Code a path from which it infers the language. `startLine` numbers the lines, beginning at the number given. This JavaScript call names the language and numbers two lines from 1:

```javascript
Code({
  language: 'javascript',
  startLine: 1,
  source: "const name = 'mods'\nconsole.log('hello ' + name)",
})
```

In the VS Code extension, `source` appears as plain text without colors or line numbers.